A user steps away from a chat for twenty minutes and then replies. The server-held conversation in the Claude Messages API may or may not still exist: the planning figure is 5 minutes from the last stored response, it can end sooner, and the API sometimes picks a longer time of up to 1 hour that can vary between responses and should not be counted on. You have no way to set the time. Deletion always comes within 1 hour of last use. These limits apply to message threads, a best-effort beta feature.